Staff at a film post-production house label their Cowork cloud work with a production's cost code. The developer of the studio's budgeting tool has been copying those codes from a shared spreadsheet and wants them from the session records instead.

The Compliance API already carries them as tags. A user can set tags on a remote session, such as a Cowork session in the cloud, when that user owns the session and it isn't in a project. Only eligible Claude Enterprise organizations have tags.

Both remote session endpoints return a `tags` object, in the same format as a chat's `tags` object:

- `GET /v1/compliance/apps/sessions/remote`
- `GET /v1/compliance/apps/sessions/remote/{session_id}/messages`

```json
"tags": {
  "cost_code": "CC-4410"
}
```

Calls need a Compliance Access Key with the `read:compliance_user_data` scope. An Admin API key (`sk-ant-admin01-...`) gets 403 Forbidden. Coverage of some products is in beta.